Data delivered to a Zoom Chatbot API webhook handler should be treated as untrusted input and parsed with care. The request that carries it should also be verified, using Zoom's own verification guidance. These two instructions open the handler checklist found in the webhook events reference of the Team Chat skill, part of the partner-built Zoom plugin for Claude in Anthropic's knowledge-work-plugins repository.